Dmitri, who runs growth at a note-taking app, asked Claude to "analyze the market" and got a sprawling survey that nobody on his team finished reading. It also said little about pricing, which was his real concern.

Two changes to the prompt fix a competitive teardown in Claude Cowork. First, he should name competitors, not a category. Two or three named products keep the research targeted and the comparison matrix readable. Second, he should list the sources to browse, because that list sets the research scope. "Product, docs, changelog, pricing page, and recent reviews" makes the teardown cover what rivals ship, what they charge and what customers actually say. With his rivals' names swapped in, his request could begin:

```
Build a competitive teardown of Acme and Northwind against us. Browse their product, docs, changelog, pricing page, and recent reviews, and produce a feature and positioning matrix.
```